Benchling is an R&D platform for biotech. Scientists work in it every day to manage data, document experiments, run analysis and collaborate with colleagues. According to Anthropic's customer case study on the company, Benchling uses Claude in Amazon Bedrock to embed AI agents directly into these scientific workflows. The agents are meant to automate tedious tasks for researchers who work with complex biological data.